`--check-integrations` is a flag of the cold-start-interview skill in Anthropic's commercial-legal plugin (anthropics/claude-for-legal). It re-runs the availability check for CLM (contract lifecycle management), e-signature, document storage and Slack, and updates `## Available integrations` in the team practice profile. No re-interview takes place. It is intended for when a user connects or disconnects an MCP (Model Context Protocol) connector and wants the plugin to notice without rerunning full setup.

```
/commercial-legal:cold-start-interview --check-integrations
```